The per-tool-call request limit in MCP elicitation counts every form and link request that a remote MCP server sends during one tool call, added up across all rounds. A round is one `input_required` result and the call that answers it. In a Claude chat conversation on specification version 2026-07-28, the total should stay at 10 or below. Beyond 10, Claude can cancel further requests without ever showing them to the person.